**On a really hard eval, my starting Claude tier only passes at medium effort. What do I test next to cut cost?**

Once that medium-effort configuration is the incumbent (your cheapest passing option so far), step down to the mid tier at low effort. If it fails, step right to the mid tier at medium effort, provided its projected cost is under the incumbent's. This is the path in a replay of a measured migration on a frontier-hard eval. The actual program never ran the mid tier's low-effort probe, although it projected cheaper than the configurations it did run. It did run the mid tier at medium effort, which came in under the incumbent's cost and failed badly. The walk stops there.